**Troubleshooting: Claude apps gateway boot failures, load warnings and telemetry**

These entries cover gateway behavior introduced in Claude Code 2.1.274 (September 17, 2026).

**Symptom: the gateway exits at boot because Postgres is unreachable.**
Read the boot error first. Since 2.1.274 it has pointed to `store.postgres_url` and to the configured timeout, which are the two values to check. If the URL is correct and the database is slow to accept a connection, lengthen the connect timeout with `store.connect_timeout_seconds` in the gateway config. The default is 5 seconds.

**Symptom: the database comes up a few seconds after the gateway starts.**
Before this release, that gap could fail the boot. Version 2.1.274 made the gateway try its first Postgres connection up to three times before exiting, so a database reachable a few seconds late stopped being fatal. The gateway still exits when all three tries fail.

**Symptom: a warning says a replica has too many requests open.**
A gateway replica sends 256 requests upstream at once. The release added a warning that appears when a replica holds more open requests than that number. To confirm the limit, check the startup log, where a line showing it was added in the same version.

**Symptom: Claude Desktop or Cowork telemetry has to be traced to a user.**
Look for `enduser.sub`. This field holds the subject from the identity provider (IdP), and 2.1.274 added it to the telemetry that Claude Desktop and Cowork send through a Claude apps gateway.